An insurance-quote chatbot is moving from Vertex AI to Claude Models on Google Cloud (Anthropic managed). Its code edits conversation history and sends `thinking.block_binding` with `input_transformations`. The operations staff also hope to see each Claude call appear in their tracing tool.

Neither item can be assumed on the new platform. The first is the thinking block-binding controls. They are in beta on Vertex AI, but that status belongs to Google's platform; on the Anthropic-managed one they are unconfirmed, not verified either way. Unless the feature's docs page names this platform, the team should test the controls before relying on them.

The second is OpenTelemetry tracing of API spans (destinations). It can be counted on only if the API tracing docs page names Claude Models on Google Cloud (Anthropic managed), so that page settles the question.